Before upgrading an outdated tunnel client, answer two questions about your Claude Enterprise MCP tunnel. Did it come from the research preview, and is it on a release earlier than 3.0.0? If both answers are yes, use the upgrade from research preview. In every other case, move to the latest release. The tunnel client signals that it needs one of these upgrades by logging `is below minimum supported version`.